**Q: We reach Google's aiplatform API over Private Service Connect. How do I get the Claude apps gateway to use that endpoint?**

Set `base_url` on the `vertex` upstream, the entry in `gateway.yaml` that sends model requests to Google Cloud's Agent Platform. That field overrides the aiplatform endpoint the gateway would otherwise call, which is how you route through Private Service Connect:

```yaml
upstreams:
  - provider: vertex
    region: us-east5
    project_id: example-prod
    auth: {}
    base_url: https://us-east5-aiplatform-<endpoint-name>.p.googleapis.com/v1
```

Substitute your own endpoint name for `<endpoint-name>`. The example URL uses the `p.googleapis.com` host and ends in `/v1`. The empty `auth` block still authenticates with Application Default Credentials.